**I'm new to hiring, so forgive me, but why all the fuss over a few payroll fields? I figured a wrong entry is a quick fix whenever someone spots it.**

The hiring-screener skill in Anthropic's small-business plugin sees it as more serious than that. According to its gotchas file, which catalogs the skill's failure modes, a new hire's pay rate, classification and start date have legal and tax consequences. The file warns that a misclassification found six months later is expensive, and by that point "nobody remembers who typed it." For that reason the skill has Claude show the exact values and confirm each with you, the owner, before handing them off, instead of creating the payroll record on its own.